**Forum thread: "Claude searched the web, but I never sent a `tool_result`. Did I skip a step?"**

*The question.* I ran this with the Anthropic Python SDK and got an answer with citations straight away. Tutorials for custom tools all show two API calls. Is mine incomplete?

```python
import anthropic

client = anthropic.Anthropic()
response = client.messages.create(
    model="claude-opus-5-6",
    max_tokens=4096,
    tools=[{"type": "web_search_20260209", "name": "web_search"}],
    messages=[{"role": "user", "content": "What is the latest on the Mars rover?"}],
)
print(response.content)
```

*Accepted answer.* Nothing is missing. Claude Platform sorts tools by where their code runs, and you picked a server tool, whose calls Anthropic executes on its own infrastructure. The search happens there, and the cited results come back in the response to the request you sent.

Those tutorials use client tools, whose calls your application executes. With something like `get_weather`, Claude can only ask for the call. Your code performs the lookup and returns the output in a second request, inside a `tool_result` block, and only then can Claude reply with the answer.

Your tool entry is complete too. It has just `type` set to `web_search_20260209` and `name` set to `web_search`, with no `description` and no `input_schema`, which matches Anthropic's minimal example, down to `claude-opus-5-6` and `max_tokens=4096`.

Other server tools include `web_fetch`, `code_execution` and `tool_search`, and they normally spare you the execution step in the same way.

One caveat applies if you later add your own functions to that `tools` list. Should Claude call a server tool in the same group of parallel tool calls as one of your client tools, the "results arrive directly" behavior no longer holds, so plan for that case before mixing the two kinds.